A wholesale flower distributor's developer is sketching one giant instruction document to teach Claude everything account reps do: reports, pipeline lookups and customer record updates. One document seems tidier than several.

With Agent Skills (instruction directories built around `SKILL.md`), the recommended order is the reverse. Teams begin with narrow, workflow-specific Skills instead of broad, multipurpose ones, and consolidate related Skills as patterns emerge across the organization. The developer would start with three:

- `formatting-sales-reports`
- `querying-pipeline-data`
- `updating-crm-records`

Later these can become a single `sales-operations` Skill, under one condition: the consolidated Skill's evaluations must confirm performance equivalent to the individual Skills it replaces. If `sales-operations` handles record updates worse than `updating-crm-records` did, the merge waits and the three narrow Skills stay in place.